# Claude Platform on AWS: Who Operates It and Why That Matters

Claude Platform on AWS is a way to reach the Claude Developer Platform through AWS infrastructure while Anthropic remains the operator of the service. AWS supplies three things around the API. Requests are authenticated with SigV4, the AWS request-signing scheme. Access is controlled through AWS IAM. Charges arrive through AWS Marketplace billing.

The identity of the operator determines what a developer can expect from the API. Since Anthropic runs Claude Platform on AWS, its API surface matches the first-party Claude API with same-day parity. Some individual features are exceptions to this, so the match holds as the general rule without covering every feature.

Parity extends to how models are named. A request uses the same bare model ID that the first-party API accepts, for example `claude-opus-5-6` or `claude-sonnet-5-6`, and nothing is placed in front of it.

Amazon Bedrock is a separate offering that is easy to confuse with this one, because both involve Claude and AWS. Bedrock is partner-operated, which means that AWS runs the service. Its release schedules vary, it carries a subset of the features, and its model IDs begin with the prefix `anthropic.`.

| | Claude Platform on AWS | Amazon Bedrock |
|---|---|---|
| Operator | Anthropic | AWS |
| Features | First-party API surface, with per-feature exceptions | A subset |
| Release timing | Same-day parity | Varies |
| Model IDs | Bare, such as `claude-opus-5-6` | Prefixed with `anthropic.` |